**Does `/ultrareview --post` still start another cloud session to leave the PR comment?**

*I remember it launching a second session purely to post the findings on the pull request. I ran it recently and didn't see one. Did posting fail?*

A missing second session is expected on current versions. Claude Code 2.1.269, released September 11, 2026, changed `/ultrareview --post` so that it posts the PR comment directly when the findings arrive. It also prints the link to the comment, which is what to look for when checking that the post went through. The behavior you remember, where a second cloud session was started to post the comment, is what this change replaced.

```
/ultrareview --post
```